**Q: Can I trim the per-request overhead of `computer_toolset_20260801`? My app never zooms in.**

Yes. Disable the toolset's `zoom` member with `configs` and about 410 input tokens drop off each request.

For context, declaring `computer_toolset_20260801` on the Claude API with its default members adds about 4,500 input tokens: roughly 4,590 on Claude Sonnet 5 and roughly 4,520 on the other supported models. That total already includes both the definitions of the member tools and the tool use system prompt that the API inserts, so don't add the system prompt again in your estimate. Without `zoom`, expect about 4,180 on Claude Sonnet 5 and about 4,110 elsewhere. Computer use otherwise follows standard tool use pricing, so these are ordinary input tokens at your model's rate.